A Model Context Protocol (MCP) client on specification version 2026-07-28 can subscribe to four kinds of event. To learn that tools changed (`notifications/tools/list_changed`), it sets the boolean `toolsListChanged`. For prompt changes (`notifications/prompts/list_changed`) it sets `promptsListChanged`, and for changes to the resource list (`notifications/resources/list_changed`) it sets `resourcesListChanged`, both booleans too. To get `notifications/resources/updated` for particular resources, it puts their URIs in the `string[]` field `resourceSubscriptions`. None of the four is required, and an omitted one means no subscription to that type. Together they form the `notifications` filter of `subscriptions/listen`.